Timing differs for the two things that an Android app injects into a WebView running Zoom Virtual Agent. User context config has to be in place before anyone interacts with the page, whereas the bridge script waits for an event and is injected when `zoomCampaignSdk:ready` fires. This guidance comes from the third and fourth steps of the Android WebView lifecycle in the virtual-agent skill of the partner-built Zoom plugin.